**Why an advisor upgrade belongs in a new conversation**

A running conversation on Claude Fable 5.2 can get a 400 error after its advisor is swapped and earlier thinking blocks are resent. The error is a failed prefix check, the per-request test for mid-conversation changes to `system`, `tools` or earlier messages. Only setting `prefix_mismatch_behavior` to `"drop_block"` lets that request through, without the affected reasoning. Starting fresh conversations avoids the problem. The swap is such a change because setting `claude-fable-5-2` or `claude-mythos-5-2` as the advisor means editing `model` inside the `tools` definition of the advisor tool (beta).